**When my async-tools agent exits, should it fire one last request so Claude hears about the unfinished jobs?**

No. With async tools on the Claude Messages API, a slow call first gets a `tool_result` with `"status": "running"` and a final result later. At shutdown, normal or after an error, Anthropic's Python example loop only updates `messages`, in a `finally` block, and sends nothing. Calls that already finished get their real final results. Each call still running gets a failed result that names its work:

```python
{"type": "tool_result", "tool_use_id": tool_use_id,
 "content": "api: This tool call was stopped before it finished. Its outcome is unknown.",
 "status": "failed"}
```

These results matter if the conversation is sent again later. For that case, save `messages` in the same `finally` block, even if the loop failed.